A stream parser built for SSE sits in the codebase of a radio station's caption generator, and its developer now has to reach Claude through the station's Amazon Bedrock account using `InvokeModel`. She assumes the same parser will read the streamed reply.

It is the wrong fit. `InvokeModel` and `Converse` are the two APIs of Bedrock's `bedrock-runtime` endpoint, and that endpoint encodes streams in AWS event-stream format, not SSE. Instead of adapting her SSE code, she can let a client library handle the call: Anthropic's client SDKs support Bedrock, and an AWS SDK such as Boto3 can be used directly.

If keeping SSE matters more to her than using `InvokeModel`, Bedrock has a second endpoint, `bedrock-mantle`. For the models available there, the integration called Claude in Amazon Bedrock streams with SSE through the Messages API.